**Thinking blocks from `claude-haiku-5-5` are account-bound**

A thinking block holds the thinking that a Claude model produces while working on a request. On Claude Haiku 5.5 (`claude-haiku-5-5`), each such block is bound to an account. It works in two places: the account that generated it, and any account linked to that one. A thinking block from Claude Haiku 5.5 does not work in an account that has no link to the generating account.